**The listing shows six outputs, but my folder has five**

*My Python downloader for self-hosted Claude Managed Agents writes each output to `file.filename`. No errors appear, yet one file is missing on disk.*

Check for duplicate names. Output file names in a session can repeat, so saving by name can overwrite one file with another. Use the file ID as the local name instead:

```python
betas = ["managed-agents-2026-04-01", "self-hosted-files-2026-12-09"]

for file in client.beta.files.list(scope_id=session_id, betas=betas):
    if file.downloadable:
        with client.beta.files.with_streaming_response.download(
            file.id, betas=betas
        ) as content:
            content.stream_to_file(file.id)
        print(f"Saved {file.filename} as {file.id}")
```

The printed line records which name belongs to which ID. The `downloadable` check skips your own uploads, which can't be downloaded. This uses the Files API preview on your own server.